# What Works and What Fails: Event Handling in the Zoom Video SDK for Linux

The Zoom plugin's Linux troubleshooting guide (anthropics/knowledge-work-plugins) sets failing approaches against working ones in three areas.

**Keeping the process alive.** A `while (running) { sleep(500ms); }` loop fails, because the SDK dispatches events through Qt/GLib internally; `onSessionJoin` and the other delegate callbacks never fire. A GLib main loop is required:

```cpp
gboolean timeout_callback(gpointer data) {
    return TRUE;
}

loop = g_main_loop_new(NULL, FALSE);
g_timeout_add(100, timeout_callback, loop);
g_main_loop_run(loop);

if (loop) g_main_loop_quit(loop);
```

**Calling the SDK from another thread.** A direct call from a `std::thread` or any background thread returns error code 2, `ZoomVideoSDKErrors_Internal_Error`, since every SDK call must run on the GLib main thread. The working approach is `g_idle_add()`, which is thread-safe and queues work onto the main loop:

```cpp
struct CallContext {
    IZoomVideoSDK* sdk;
    std::string data;
};

static gboolean executeOnMainThread(gpointer data) {
    auto* ctx = static_cast<CallContext*>(data);
    // Make SDK calls here — this runs on the GLib main thread
    delete ctx;
    return G_SOURCE_REMOVE;
}

auto* ctx = new CallContext{sdk_, someData};
g_idle_add(executeOnMainThread, ctx);
```

**Receiving video.** Linux has no Canvas API, so video goes through the Raw Data Pipe. An app that never subscribes to a user's pipe receives no frames. The guide subscribes inside a callback:

```cpp
void onUserVideoStatusChanged(..., IVideoSDKVector<IZoomVideoSDKUser*>* userList) override {
    for (int i = 0; i < userList->GetCount(); i++) {
        IZoomVideoSDKUser* user = userList->GetItem(i);
        IZoomVideoSDKRawDataPipe* pipe = user->GetVideoPipe();
        pipe->subscribe(ZoomVideoSDKResolution_720P, videoDelegate);
    }
}
```

This subscription depends on the first point, because without the GLib main loop no delegate callback runs at all.